**What a Claude Tag credential matches after a refused update**

The old hosts and paths stay in place when an update to a Bundle credential is refused as a duplicate. Suppose you change a credential's `allowed_hosts` and `path_prefixes` to values that a second credential of the same Bundle already has. The Claude Tag API (a beta for Claude Enterprise organizations only) answers with status `409`, and your credential retains the hosts and paths it had before the request. The code on that response is `credential_already_exists`.